**Merge queues and Dependabot in the Claude Security workflow**

With a merge queue in use, the commented `# merge_group:` line under `on:` gets uncommented; the scan job does not run in the queue, and a skip counts as passing. Runs by Dependabot on the repository's own branches are skipped in the same way. Both skips come from the condition below, which is marked to be kept on the `claude-security` job in the Claude Security plugin's sample GitHub Actions pull request workflow.

```yaml
if: >-
  github.event_name != 'merge_group'
  && (github.actor != 'dependabot[bot]'
  || github.event.pull_request.head.repo.full_name != github.repository)
```